Every Monday, someone at a newsroom-assistant vendor opens an S3 bucket by hand to see whether any misuse reports have turned up. The product runs Claude on Amazon Bedrock for publishers, and the team worries that a weekly look leaves too little time to answer.

The reports are Safety Cases, part of Enterprise Frontier Safeguards (EFS), the program that keeps retained prompts and responses in customer-controlled storage. On Amazon Bedrock, a platform gets alerts for new Safety Cases by using S3 event notifications.

That mechanism fits because Cases on Bedrock arrive only as files: automated review finds possible misuse, and a Case file appears in the bucket under `review-cases/`. The vendor replaces the manual check with S3 event notifications on that bucket. Timing matters here, since the response in `review-responses/CASE_ID.json` is due within 7 calendar days of the Case's arrival.